# Replacing a long conversation with a summary

An application can swap the earlier turns of a Claude API conversation for a summary of them. It makes a `POST /v1/messages` call whose response contains nothing but a `compaction` block and ends with the `stop_reason` value `"compaction"`. From then on, the application puts that block at the start of `messages` and drops the turns that the block covers. Such a call is a compaction request, triggered by the `compaction` parameter listed in the beta API reference. A request that sets it may not also set `context_management`.